Someone writing the FAQ for a church-bulletin drafting app wants to list every message that congregations might receive from Anthropic, so that staff recognize them.

For Linked billing, the beta Claude Platform feature in which a customer's Claude organization pays for an app's usage, Anthropic emails the customer at these times:

* When linking completes.
* When the customer unlinks the app. The email doesn't name who unlinked it.
* When the app's back end ends the connection through the API.
* At 80 percent of a spend cap and again at the cap, except for a $0 USD cap.

Emails about linking and unlinking link to the customer's Linked platforms page. The FAQ should say "may receive," because some organizations get no emails at all and Anthropic doesn't guarantee sending or delivery.